# Design note: adding to and subtracting from Claude Code's managed MCP set

This note describes how an organization can shape the servers Claude Code loads once `managed-mcp.json`, the file with exclusive control over MCP, is deployed.

**Baseline.** The strictest version of the file is `{"mcpServers": {}}`. It blocks all MCP servers except the ones that load under exclusive control. `claude mcp add` fails with the enterprise-policy error, and previously configured user servers are gone by each user's next session.

**Additions.** Servers provided through the `managedMcpServers` setting, and whatever else is allowed alongside the managed set, load even under the empty map. A design that aims to disable MCP entirely must leave those keys unset.

A design that wants claude.ai connectors needs one of those additions. Deploying the file suppresses the connectors Claude Code fetches itself, even those configured for the organization in the claude.ai admin console. Setting `"allowAllClaudeAiMcps": true` in a managed settings source restores the set that would load without the file. It doesn't restore plugin-provided servers.

**Subtractions.** `deniedMcpServers` is the tool for removal. It blocks individual connectors while `allowAllClaudeAiMcps` is on, since allowlists and denylists still govern them. It also keeps a server defined in `managed-mcp.json` from loading, through a matching entry in managed or user settings. The allowlist plays a smaller part for the file's servers: only those using `${VAR}` expansion outside `env` need an `allowedMcpServers` entry.

**Who controls what.** A user can deny one of the file's servers in user settings but cannot bring suppressed connectors back. `allowAllClaudeAiMcps` is ignored in user and project settings. It counts only in server-managed settings, an MDM-deployed plist or HKLM registry key, or a system `managed-settings.json` file.